# Code review: turning SSH off through Claude Code managed settings

On these devices, users applied the Claude Desktop configuration locally. The goal is to turn off SSH remote sessions, which run only on hosts named in `sshHostAllowlist`. The submitted Claude Code managed-settings file reads:

```json
{
  "sshHostAllowlist": "none"
}
```

**The location is right.** Claude Code has its own `sshHostAllowlist`, and for locally configured devices the list belongs in a Claude Code managed-settings file or an OS policy.

**The value is wrong.** From Claude Desktop 20.10192.0 on, a word in place of the list is treated as the name of a host, so `"none"` allows a host called `none`. Turning SSH off takes an empty list:

```json
{
  "sshHostAllowlist": []
}
```

**The fix can still be outranked.** No Claude Desktop managed profile governs these devices, so each user chooses which configuration the app uses. An allowlist delivered by a different organization's admin console, or by a bootstrap server that our organization doesn't operate, can take priority over the one in this file.

**Closing that gap.** Deploy a machine-scoped Claude Desktop profile:

1. Set `forceLoginOrgUUID` to our Claude organization's ID. Signing in then can't move the device to another organization's admin console configuration.
2. Add our inference provider keys or bootstrap keys to that profile, or set up the inference provider in the admin console.

Step 2 matters because the profile makes Claude Desktop stop reading the configuration that users applied. Their inference provider and their other locally applied settings stop being read along with it.